**Q: Format of the cost log in the Claude Code Migration Kit's translation step?**

A: The prompt `prompts/04-translation-kickoff.md` tells Claude to append one timestamped line for the step to `migration/cost-log.tsv`. If the file is absent, Claude creates it with this header, where `\t` is a tab:

```
step\ttimestamp\twall_clock_min\ttokens\tsubagents\tmodel
```

Rows are plain tab-separated values with no `key=` prefixes. Real values go in where they are available, and `unknown` goes in where they aren't. The prompt gives this as a valid row:

```
3	2026-06-11T14:02Z	21	2035336	35	claude-sonnet-4-6
```

The step number and the values vary, while the format stays the same.